**Troubleshooting: a user's Connection ID is hard to find in the Claude Console**

*Context:* Sign in with Claude (Beta Service). You want to know whether one person's Claude account is linked to your OAuth app. That link is recorded as a sign-in connection.

**How the lookup works.** With the Admin role, open the app from `https://platform.claude.com/customers/oauth-apps`. Take the person's **Connection ID** from the **User events** tab, then search for it under **Linked customers** on the **Overview** tab, which lists active connections of every type.

**Symptom: no row on Overview shows the person's name.** This is expected. A sign-in connection appears with the type `individual`, and its row doesn't name the user, so the ID is what you match on. For sign-ins that ask only for sign-in scopes, the connection belongs to the user instead of an organization, and each user has at most one with your app. An organization that linked the app for billing is managed as a linked customer.

**Symptom: the sign-in is listed, but without a Connection ID.** The tab shows an ID only for sign-ins that have one. A connection is created when the user approves offline access, which lets your app keep its access and get new ID tokens without another sign-in. A sign-in without offline access makes none.

**Symptom: the person has no sign-ins listed.** **User events** reaches back 28 days. Someone whose last sign-in is older won't appear there.

**Symptom: you can't tell which event is theirs.** **Identity** shows the `sub` from the user's ID token claims when the sign-in used the `openid` scope.

If the goal was to unlink and no ID turns up, ask the user to unlink the app on claude.ai.